A web agency's PHP intranet has a page titled "Our Anthropic team". It looked right until the agency grew, and now some colleagues are missing from it. The code reads:

```php
$client->beta->organization->users->list(limit: 10)->getItems()
```

The call lists members through Claude Platform's Admin API, which manages the organization. In the PHP SDK, `->getItems()` returns a single page, so anyone on a later page never reaches the intranet. The method that auto-pages, fetching further pages as the loop continues, is `->pagingEachItem()`:

```php
foreach ($client->beta->organization->users->list(limit: 10)->pagingEachItem() as $user) {
    // render $user
}
```

`->pagingEachItem()` is available from PHP SDK version 0.55.0 on, so the developer checks the installed version before switching. `->getItems()` still fits a view meant to show one page only.